A team lead committed a setting to the repository's `.claude/` folder so sessions would begin with Claude asking before every edit. One developer's sessions in that folder still open with edits accepted automatically, and the lead suspects the setting is broken.

It probably isn't. In the **Code** tab of Claude Desktop (Claude Code), `permissions.defaultMode` in a settings file sets the default permission mode for new local sessions. However, a mode someone picks in a local session is remembered per folder and takes priority over a `defaultMode` in the project's `.claude/` settings. Plan is the exception, since picking it affects only that session.

A new local session can also begin in a `defaultMode` from `~/.claude/settings.json` or from managed settings. Each developer should look at the permission mode before sending the first message.